**Won't subagents bloat my coordinator's context?**

*If five helpers each read a pile of material in a Claude Managed Agents session, doesn't all of it end up in the main agent's context window anyway? And do they take turns?*

Neither happens. In a Claude Managed Agents (beta) multiagent session, every delegated piece gets its own thread, a context-isolated event stream that starts with a fresh context window. The reading a subagent does stays in that thread. Only the subagent's report returns to the coordinator, the agent that handed out the work, which keeps the coordinator's context small.

As for timing, the threads run in parallel inside the same container, so your five helpers can work at once.